A hospital IT technician named Marek has unpacked the Linux kit for a video bot and is about to compile. A colleague warned him that some helper libraries have to be put in place first, and he asks which ones and how.

In the Zoom plugin's Video SDK Linux session-join example (from Anthropic's knowledge-work-plugins repository), the step before building copies the bundled Qt5 libraries into `lib` and gives each one a link without its version suffix:

```bash
cp -r samples/qt_libs/Qt/lib/* lib/
cd lib
for lib in libQt5*.so.5; do
    ln -sf $lib ${lib%.5}
done
cd ..
```

The loop visits every file matching `libQt5*.so.5`, and `${lib%.5}` drops the trailing `.5`, so each symlink ends in `.so`. Marek runs these lines from the extracted `zoom-video-sdk-linux_x86_64` directory and returns there with `cd ..` before building.